# Post-incident review: a cleanup script and an open Safety Case

This review describes a hypothetical incident in Enterprise Frontier Safeguards (beta). The Case bucket is the Amazon S3 bucket where Anthropic writes Safety Cases, which are JSON files asking a team to investigate messages.

**What happened.** An engineer wrote a script that moved each file out of `review-cases/` into an archive folder once a reviewer had responded. One moved file still had `status.type` set to `open`. No closed version of it ever appeared.

**Why.** Anthropic updates a Safety Case file in place, including when the case closes. If it can't find a valid file, it doesn't write a closed one. A Safety Case file must never be moved or edited, and it must not be deleted while it is `open`.

**What was lost.** Only a closed file carries `status.reason`. That value is `null` when Anthropic gave no reason; otherwise its `type` is `responded`, `window_ended` or `ended_by_anthropic`, and Anthropic can add more values. The team could not read from the file whether the case had closed as `responded`.

**A fix that was rejected.** Someone proposed replacing the script with a new lifecycle rule. Editing the lifecycle rules directly is not allowed: an added expiry rule, or a missing required one, makes the bucket fail **Test setup** or a later check.

**What the team did.** It retired the script, because files already expire. Cases, Safety Notices and responses go after 2,555 days (about 7 years) by default, and Transcripts in `transcripts/flagged/` after up to 30 days. For longer retention of the first three, the supported control is `ReviewExpiryDays` (CloudFormation) or `review_expiry_days` (Terraform), set when the setup file is deployed. An expired, replaced or deleted file of those kinds remains as a noncurrent version for up to that many days.